# Review comments on a draft ZDR onboarding page

A reviewer checked an internal draft describing Claude Code on Claude for Enterprise with Zero Data Retention (ZDR), under which Anthropic doesn't store Claude Code prompts and responses after returning them, except to comply with law or combat misuse.

> "An admin turns ZDR on in settings."

Incorrect. ZDR is for qualified accounts and is requested through sales or the Anthropic account team. The account team files the request internally, and Anthropic enables ZDR on the organization after reviewing it and confirming eligibility. Add that all enablement actions are audit-logged.

> "Publish your results as an artifact from Claude Code."

Remove this. Artifacts in Claude Code are disabled under ZDR because their content has to be stored on Anthropic-operated infrastructure.

> "If artifacts are blocked, use Claude Docs or Claude Sheets from Claude Code."

Both count as artifacts, so the same block covers them.

> "Use Claude Tag in your team channel."

Cut this line too. Claude Tag keeps channel memory and session transcripts, and a ZDR organization has it disabled.

> "ZDR limits us to a single model."

This overstates the restriction. The Covered Models, which require data retention by default, are Claude Fable 5.2, Fable 5.1, Fable 5 and Claude Opus 5.6. Access to the three Fable models follows the Covered Models policies. Opus 5.6 needs Anthropic's confirmation of eligibility for internal use under ZDR and acceptance of any required terms. All other models, including Opus 5.5, stay available in Claude Code under ZDR.